A bootcamp student, Kofi, is trying Claude on his first GitHub project and is about to paste his Anthropic key straight into the workflow file to get a quick test running. The Claude Code Action setup guide warns against this: API keys must never be committed directly to a repository, and GitHub Actions secrets should always be used. A literal value exposes the key:

```yaml
# ❌ WRONG - Exposes your API key
anthropic_api_key: "sk-ant-..."
```

Kofi stores the key as a repository secret named `ANTHROPIC_API_KEY` and writes a reference in the workflow, so the committed file contains the secret's name and not the key:

```yaml
# ✅ CORRECT - Uses GitHub secrets
anthropic_api_key: ${{ secrets.ANTHROPIC_API_KEY }}
```